Placing `Sleep(200)` between one subscribe call and the next is how the partner-built Zoom plugin, in anthropics/knowledge-work-plugins, tells developers to deal with subscriptions made too often in the Zoom Video SDK for Windows. The advice applies to one failure reason in particular. An app sees it in the `onVideoCanvasSubscribeFail` callback as the number 6, whose name is `ZoomVideoSDKSubscribeFailReason_TooFrequentCall`.

```cpp
ZoomVideoSDKSubscribeFailReason_TooFrequentCall = 6
```